**Intermediate directories in srt's Windows profile grant**

Anthropic Sandbox Runtime's profile grant on Windows (alpha) makes a list of per-user tool directories readable to sandboxed commands and keeps a list of excluded paths. It also lets those commands list and pass through the profile directory itself and every directory on the way to a listed or an excluded path. `AppData`, `AppData\Roaming`, `AppData\Local` and `AppData\Local\Microsoft` are examples. The other files in these directories are not readable.